The Replay Theater mod for Claude Code works around a keyboard rule when it opens its pane of edit diffs. In Claude Code mods (plugins that can draw UI), a pane only takes the keyboard while nothing else holds it. Pressing the Replay button in the band above the prompt means the band holds the keys. Replay Theater therefore hides the band and waits briefly before it opens the pane.